Overall accuracy is a single figure for how often a classifier was right, and in an eval of a Claude app it can conceal a tradeoff. A variant, such as a rewritten prompt or a different model, may score higher on accuracy while having given up recall for precision or moved the false-positive rate. Placing each confusion-matrix metric in its own report column exposes the exchange, which lets the developer decide which side of it they care about.